Karim built support for agent workflow instructions into his company's Model Context Protocol (MCP) server, and he keeps a private spreadsheet of design changes he hears about. He also has an idea that would alter the base protocol itself, and he is unsure where it should go.

Two separate channels apply. Changes to the MCP Skills extension (`io.modelcontextprotocol/skills`), which the Skills Over MCP Working Group maintains and evolves, are tracked in the decision log at `docs/decisions.md` in the modelcontextprotocol/ext-skills repository on GitHub. That log can replace his spreadsheet. Related changes to the core MCP protocol take a different route: the group proposes them through the SEP process, the proposal process that produced SEP-2640, the Skills Extension. Karim reads the decision log to follow the extension, and his core protocol idea belongs in the SEP process.